**First week with Claude Managed Agents, and I'm confused: is the model chosen on the session or on the agent? And how does a session point at an agent?**

The agent holds that choice. In Claude Managed Agents, which is in beta, an agent defines Claude's behavior inside a session, including the model, the system prompt, the tools and the MCP servers. A session is an instance of that agent running in an environment, and its create request refers to the agent in one of three ways. A bare ID string selects the latest agent version. An object with `type: "agent"` pins a specific version, as in the Python value `{"type": "agent", "id": agent.id, "version": 1}`. An object with `type: "agent_with_overrides"` changes parts of the configuration, such as the model, for that single session. All three go in the same `agent` field.